**Design note: write-only Secrets access on cma-dispatcher's direct path**

`cma-dispatcher` assigns each Claude Managed Agents (CMA) session a sandbox pod on Kubernetes. Under `-claim-mode direct` it creates the Sandbox object itself, and the pod proves its identity with a nonce. The nonce is a fresh per-sandbox value held in a Secret that only the pod's `fetch` container reads.

*What the path requires.* In place of the claim path's grants (`-claim-mode sandbox_claim`), the direct path calls for these rules:

```yaml
- apiGroups: ["agents.x-k8s.io"]
  resources: ["sandboxes"]
  verbs: ["create", "get", "list", "watch", "patch", "delete"]
- apiGroups: ["extensions.agents.x-k8s.io"]
  resources: ["sandboxtemplates"]
  verbs: ["get"]
- apiGroups: [""]
  resources: ["secrets"]
  verbs: ["create"]
```

*What the last rule means.* The Secrets grant stops at `create`. The dispatcher writes a sandbox's nonce Secret a single time, and from then on it has no way to read it back, modify it or remove it.

*Who cleans up.* Removal falls to Kubernetes garbage collection. Every nonce Secret carries an ownerReference that points to its Sandbox, and that reference is how the Secret gets collected. The dispatcher holds `delete` on `sandboxes` but not on `secrets`.

*The cost.* A Sandbox that outlives a dispatcher process can end up with more than one nonce Secret. Each time a Sandbox is re-armed after a restart, its earlier nonce Secret remains, since the dispatcher lacks the verb to delete it. The earlier Secret lasts until the Sandbox itself is deleted.